AgentMail is a connector listed in the Claude marketplace under the tagline "Email inboxes for AI agents." It gives an AI agent an email inbox of its own. With the connector added, either the agent or the person working in Claude can create a dedicated inbox on the fly. From that inbox they can send new mail, receive messages, reply and forward, with the full thread context available along with drafts and attachments. All of this happens through tool calls.